Kwame runs a small study group for career changers who use Claude Code. His students keep forgetting to type "teach me, don't just do it" when they begin working, and he wants the teaching approach to be there without anyone remembering to ask.

Anthropic's learning-output-style plugin handles this with a SessionStart hook, which injects additional context into every session. That context instructs Claude to adopt an interactive teaching approach in which the user actively participates in writing key parts of the code. Once a student has installed the plugin, it activates automatically at the start of every session, and no additional configuration is needed. Kwame should pass along the README's warning: students should install it only if they accept the token cost of the extra instructions and the interactive nature of learning mode.